Creating a file, deleting one, searching files, getting a file's metadata and listing all of a file's children each match a tool name on the Claude marketplace. In that order, the names are `canvas_create_file`, `canvas_delete_file`, `canvas_file_search`, `canvas_get_file_metadata` and `canvas_list_all_file_children`. They belong to the Zoom Canvas listing, whose tool list additionally shows `canvas_get_spec` among the tools for the Zoom Canvas connection to Claude.